**Worked example: preparing 25 files for retrieval with Unstructured Transform**

A team holds 25 enterprise files, a mix of PDFs and scanned images, and wants a searchable Q&A corpus. Building such a corpus is among the common uses named in the Claude marketplace listing for the Unstructured Transform plugin, as is preparing large document sets for a RAG (retrieval-augmented generation) pipeline.

**Batching.** One request takes up to 10 files, so 25 files need at least three requests, for example 10, 10 and 5. Every file must also stay within 50 MB. A 48 MB report fits, and a 60 MB scan is over the limit.

**Partitioning.** The plugin's configurable pipeline begins by splitting each document into structured elements. An annual report would yield titles, paragraphs, tables, lists and images, with metadata about layout and pages.

**Enrichment.** This stage is optional and consists of vision-language passes. Four are offered:

- image and table descriptions
- table-to-HTML conversion
- named-entity recognition, which identifies names in the content
- generative OCR, a form of optical character recognition

Because the collection contains scans and tables, the team chooses generative OCR and table-to-HTML conversion. It could have skipped enrichment altogether.

**Chunking.** Next, the pipeline divides the content into chunks, which are pieces intended for retrieval.

**Embedding.** In the last stage the pipeline generates embeddings, numerical representations of content, for the team's vector store.